While auditing an invoice-sorting agent, a developer lists everything that reaches Claude Opus 5.6: the user message, the tool definitions, and no system prompt. She has heard that the API adds text of its own, and she asks whether a setting removes it and whether she pays for it.

The API does add a short note to the system prompt, telling Claude Opus 5.6 its approximate writing speed. The model receives this note even when a request sends no system prompt, as hers do. No request parameter turns it off.

Her bill is unaffected by the note's text, which isn't billed. It does take up room, however: it counts toward the context window and toward any task budget set for the agent. If she sizes invoice batches to fill either limit closely, she should leave some space for the note instead of looking for a way to disable it.